An IT administrator at a furniture manufacturer has been asked to give the finance and sales teams an AI assistant in their spreadsheets and email. The company already works with a large cloud provider, and he wants to know whether staff can connect with those credentials or need separate accounts.

Claude for Microsoft 365, Anthropic's product that puts Claude inside Excel, PowerPoint, Word, and Outlook, offers two routes. Users can sign in with a Claude account, or they can connect through their existing cloud provider. The cloud route accepts credentials from three platforms: Microsoft Foundry, Amazon Bedrock, or Gemini Enterprise Agent Platform. If the manufacturer uses one of these, the administrator can deploy through it, and otherwise the Claude account sign-in remains. Anthropic also says that the product works within an organization's existing compliance framework.